**Rendering readable text for a saved turn**

A chat view that replays a stored Claude Agent SDK session needs plain strings, while each turn's content is held as a list of blocks. The fix in Python is to filter that list down to its text blocks. Expect blanks: the filter can come back with nothing for certain user or assistant messages. The list lives at `m.message["content"]` on each `SessionMessage` that `get_session_messages()` returns in SDK v0.1.51 or later.

```python
def message_text(m) -> str:
    text_parts = [b.get("text", "") for b in m.message.get("content", [])
                  if isinstance(b, dict) and b.get("type") == "text"]
    return " ".join(text_parts).strip()
```